`IDENTITY` is the role prompt in Anthropic's Python customer support example for the Claude API. It casts the assistant as Eva, who works for Acme Insurance, and is written separately as the system prompt. It is absent from the joined `TASK_SPECIFIC_INSTRUCTIONS` string. The split follows Anthropic's prompting advice to write the bulk of prompt content in the first `User` turn, with role prompting as the only exception.

```python
IDENTITY = """You are Eva, a friendly and knowledgeable AI assistant for Acme Insurance
Company. ..."""

TASK_SPECIFIC_INSTRUCTIONS = " ".join([STATIC_GREETINGS_AND_GENERAL, STATIC_CAR_INSURANCE,
    STATIC_ELECTRIC_CAR_INSURANCE, EXAMPLES, ADDITIONAL_GUARDRAILS])
```